Moving a late instruction out of the top-level `system` field and into a `role: "system"` entry in `messages` does not lower input costs without one more step. The Claude Messages API never caches by default, so each request still pays the regular input token price for the whole history. Once caching is enabled, the request with the new instruction reads the earlier turns from cache instead of processing them again. The opt-in is the `cache_control` field, set either for automatic caching or as an explicit breakpoint.